**Is `error.details.unsupported` guaranteed on a `thread_unsupported_request` error? I'd like to type it as a required string.**

Make it optional. For message threads (a Claude Messages API beta using the `thread` field and the header `message-threads-2026-08-12`), the 400 `thread_unsupported_request` includes `error.details.unsupported` only some of the time.

When the field is there, it names the feature that the thread can't handle, and removing that feature from the request is one fix. The other fix is to send the request without `thread`, carrying the full conversation, which doesn't depend on the field being present. Use that second route as well whenever `unsupported` holds a value your code doesn't recognize.